**Q: Can someone walk me through the round trips? My coding agent on the Claude Messages API has a `run_tests` tool that takes 4 minutes, and I want to make its call async.**

The typical conversation takes three requests:

1. You send the user's task, and Claude calls `run_tests`.
2. Right away, you add a result for `run_tests` with `status: "running"`. Claude says that the tests are running and calls `wait`, the wait tool that you declared in `tools`.
3. Four minutes later, when the tests finish, you add a result for `wait` and a second result for `run_tests` with the outcome. Claude reports which test failed.

The last `user` message of request 3 looks like this, where `toolu_02` is the `wait` call and `toolu_01` is the `run_tests` call:

```json
{ "role": "user", "content": [
  { "type": "tool_result", "tool_use_id": "toolu_02", "content": "A result arrived." },
  { "type": "tool_result", "tool_use_id": "toolu_01", "content": "227 passed, 1 failed: test_login" }
] }
```